**We run several scripts against the Claude Plugins API. Does List Plugins get its own request allowance, so I can ignore the other calls when I plan throughput?**

It doesn't have a separate allowance. `GET /v1/organizations/plugins` is limited to 300 requests per minute, and that budget is shared by all Plugins API `GET` requests and validation requests. Your scripts draw from the same pool when they make any of those calls.

The limit is counted against the organization in which the key was created. For a key with no organization of its own, it is counted against the parent organization. The Plugins API is for Claude Enterprise organizations only, and excludes Claude Platform (Claude Console) organizations and those with HIPAA readiness enabled.